New to her team, Amara has been asked to test a custom Claude Approvals classifier and report back, and she wonders what the result will look like. The tool is `/eval-builder classifier` in Claude Code (public beta, Claude subscription, v2.1.346 or later), which runs a classifier on past pull requests and compares its answers with the expected ones. A shortened example summary reads:

```text
Right       5 of 6 answers (83%), each by more than half of its case's 3 reviews
Wrong       pr-2092 (high, expected risk = low)
```

The `Right` line reports five correct answers out of six, or 83%, each given by more than half of its case's three reviews. The `Wrong` line names the missed pull request, `pr-2092`, where the classifier answered `high` and the expected risk was `low`. The classifier's `outputs` key must use `criteria` or `ordinal` types.